The OS identity broker is the operating system's built-in Microsoft sign-in component, available to Claude Desktop on 3P on Windows and macOS. It is the most reliable sign-in flow for Microsoft Entra Conditional Access policies that require a compliant or managed device, or that require token protection. The broker always carries the device identity claim that those policies evaluate, and it satisfies them on any supported device without relying on browser configuration.